**Q: OK, so I ran the weather tool the model asked for and I have an answer. How do I package that up for the next MCP sampling turn?**

Put it in a `ToolResultContent` block, the Model Context Protocol (MCP) type for the result of a tool use, provided by the user back to the assistant:

```json
{
  "type": "tool_result",
  "toolUseId": "call_abc123",
  "content": [
    {
      "type": "text",
      "text": "Weather in Paris: 18°C, partly cloudy"
    }
  ]
}
```

The three fields shown are required: `type` set to `"tool_result"`, `toolUseId` matching the ID of the earlier tool use, and `content`. You can optionally add `structuredContent`, `isError` and `_meta`. Keep in mind that `ToolResultContent` is deprecated as of protocol version 2026-07-28 (SEP-2577), though it remains in the specification for at least twelve months.